**Three gaps to write into the risk register**

A chief technology officer hears that every sandbox policy is formally proved and asks what could still go wrong. His architect wants an honest list.

The openshell-policy design in anthropics/claude-quickstarts, which limits the network access of Claude Managed Agents tools in NVIDIA OpenShell sandboxes, states three cases that it does not hold:

1. **Data leaving through an allowed host.** Nothing in the design stops an agent from sending data out through a host it is allowed to reach. No proof does either.
2. **Container escape.** Nothing in the design holds an agent that escapes the workload container. That boundary belongs to OpenShell and Docker.
3. **An old ceiling restored.** A ceiling is the signed file of maximum access for a kind of agent. Nothing stops an old signed one from being put back, and the design lists this as an open point.